During a long code-migration run, the cost counter on an internal dashboard sits still while the agent keeps working. The developer feeds it from the session stream of Claude Managed Agents (beta) and expected updates every few seconds.

The `session.usage` event, which carries the session's cumulative usage snapshot, has no timer behind it. Idle transitions trigger it, in two cases. First, the session sends one right before going idle, regardless of the stop reason. Second, it sends one when a thread pauses at a session budget, the spend cap that can be set on a session.

A quiet counter in the middle of active work therefore fits how the event behaves. The dashboard should expect a fresh snapshot just before each idle state and at a budget pause, and treat the displayed value as the total at that moment.